**Q: I assumed "Auto" mode in the VS Code extension means nothing gets checked at all, and "Manual" means I approve literally everything. Right?**

Neither is quite accurate. In the Claude Code VS Code extension's **Auto** permission mode, actions are still checked: a second model reviews most of them instead of asking you. The review moves from you to that model for most actions.

**Manual** mode keeps you as the reviewer, but its scope is specific. Claude asks permission before file edits and before most shell commands, which is not the same as every action.

Pick Manual when you want to see proposed edits yourself, and Auto when you'd rather have fewer prompts. To change modes, click the current mode's name at the bottom of the prompt box.